# Implementation Brief: Path and Line Rules for Go and Ruby Memory Handlers

The Go and Ruby SDKs for the Claude API have no helper for the memory tool (`memory_20250818`), so code in those languages runs the tool-use loop and dispatches on the `command` field itself. After a path passes traversal validation, the handler has to determine whether it is absent, a directory or a file. The strings below are recommended, and an application can substitute others.

| Command | Path is absent | Path is a directory |
|---|---|---|
| `view` | `The path {path} does not exist. Please provide a valid path.` | List its contents |
| `str_replace` | `Error: The path {path} does not exist. Please provide a valid path.` | "File does not exist" error |
| `insert` | `Error: The path {path} does not exist` | "File does not exist" error |
| `delete` | `Error: The path {path} does not exist` | Remove it and all contents recursively |
| `rename` | `Error: The path {old_path} does not exist` | Rename it |

One shared "not found" string would not match this table: `view` omits the "Error:" prefix, and only `view` and `str_replace` end by asking for a valid path. The `delete` and `rename` directory rules exclude the `/memories` root, which should be refused.

For a real file, `insert` needs one more check. `insert_text` lands after line `insert_line`, so in a four-line file `0` writes at the top, `2` writes below the second line, and `4` appends. Anything outside 0 to 4 fails:

```json
{
  "type": "tool_result",
  "tool_use_id": "toolu_01C4D5E6F7G8H9I0J1K2L3M4",
  "content": "Error: Invalid `insert_line` parameter: 7. It should be within the range of lines of the file: [0, 4]",
  "is_error": true
}
```